**Can the last step of Anthropic's initiating-coverage skill hand back a rough draft for me to finish?**

No. The initiating-coverage skill belongs to the equity-research plugin in Anthropic's financial-services GitHub repository, and its last step, Task 5 (Report Assembly), closes with a reminder that rules this out. The reminder tells Claude: "This is not a draft. This is not a summary. This is not an outline." What it asks for is the final publication-ready equity research report. That instruction concerns how complete the document must be. The repository's README separately says that its agents draft analyst work product for review by a qualified professional and that every output is staged for human sign-off.